**Q: I thought each Claude model just had one context size. Why does Opus 4.6 seem to hold different amounts depending on where I open it?**

The context window, meaning the amount of text in tokens that Claude can take in at once, is not a single number per model. On paid Claude plans (Pro, Max, Ultra, Team and Enterprise) it depends on two things: the model you pick and the place you use it, which can be chatting with Claude, Claude Code or Claude Cowork.

Claude Opus 4.6 shows this clearly. It has 500K tokens in chat, 200K tokens in Claude Cowork, and up to 1M tokens in Claude Code. The Claude Code figure requires selecting `claude-opus-4-6[1m]` with `/model`, and on Pro, usage credits must also be enabled.